**MCP Registry REST API: which endpoints exist?**

There are three, all under the base URL `https://registry.modelcontextprotocol.io`:

- `GET /v0.1/servers` lists all servers.
- `GET /v0.1/servers/{serverName}/versions` lists all versions of one server.
- `GET /v0.1/servers/{serverName}/versions/{version}` gets a specific version of a server. Passing the special version `latest` returns the server's latest version.

An aggregator, which is a downstream service that copies registry data into its own store, will most likely scrape the first of these. The other two take path parameters, and `serverName` and `version` must be URL-encoded. The API is read-only and unauthenticated, and the MCP Registry is in preview, so breaking changes or data resets may occur before general availability.